**Q: For coordinate clicks with the browser toolset in the Claude beta Messages API, `x` and `y` are measured from the center of the view and can go negative, correct?**

That's mistaken on both counts. `BetaBrowserCoordinateTarget` is a point in the browser viewport, given in viewport pixels, which is the same frame as a full-viewport screenshot. Its `x` counts pixels from the left edge of the viewport, and its `y` counts pixels from the top edge. Both are numbers with a minimum of 0, so negative values fall outside the schema. The object also carries `type: "coordinate"`. This target sits 200 pixels from the left edge and 50 from the top:

```json
{ "type": "coordinate", "x": 200, "y": 50 }
```